The `anthropic-workspace-id` header is how a request on Claude Platform on AWS names the workspace that it targets. Whether the caller gets in depends on identity and access management (IAM) policies that name the workspace's Amazon Resource Name (ARN); such policies grant or deny access to that workspace. For a company that gives every customer a separate workspace, these policies can restrict each IAM principal to the workspace of one customer.